**`CLAUDE_CLIENT_PRESENCE_FILE`**

`CLAUDE_CLIENT_PRESENCE_FILE` is a Claude Code variable that you set to the path of a marker file. With it set, Claude Code skips Remote Control mobile push notifications for permission prompts and questions any time you are at the machine. It applies outside server mode, the mode in which a single process runs multiple concurrent Remote Control sessions. You configure a screen-lock listener or similar tool to create the file when your screen unlocks and delete it when your screen locks.